A futures broker's client calls to ask which Treasury is cheapest to hand over against the US 10Y Note contract and what else is eligible for delivery. The broker wants that information from a single pricing step.

In the partner-built LSEG Financial Analytics Plugin, found in Anthropic's anthropics/financial-services repository, the `/analyze-bond-basis` command handles this at the second step of its workflow. It tells Claude to call `bond_future_price` with the future's RIC, the contract identifier, which is TYc1 for the US 10Y Note. From the result, Claude is told to extract five things: the fair price, the identifier of the cheapest-to-deliver (CTD) bond, the delivery basket with its conversion factors, the contract DV01 and the delivery dates.

The CTD identifier and the basket answer the client's question, and the identifier also feeds the next step, where the CTD bond is priced.